**What are `StartBlockIndex` and `EndBlockIndex` for?**

*I took over a Claude integration in C#, and one switch branch prints "blocks" with those two properties. Which input triggers it?*

That branch handles custom content documents. In the Claude API C# SDK, their citation type is `CitationContentBlockLocation`. It carries the quoted passage in `CitedText` and gives its location by block index, through `StartBlockIndex` and `EndBlockIndex`:

```csharp
switch (citation.Value)
{
    case CitationContentBlockLocation b:
        Console.WriteLine($"{b.CitedText} (blocks {b.StartBlockIndex}-{b.EndBlockIndex})");
        break;
}
```

Other document kinds have their own types. Plain text documents use `CitationCharLocation` with character indexes, and PDFs use `CitationPageLocation` with page numbers. All of them are reached through the `TextCitation` entries in `TextBlock.Citations`.